Claude Desktop on third-party (3P), which runs Claude Desktop against an organization's own inference provider, limits where user content travels on Google Cloud's Agent Platform and Amazon Bedrock. It transmits user data, prompts, and completions only to the organization's cloud service provider and to any remote MCP servers the organization chooses to configure. Google Cloud's Agent Platform carries one exception. If the organization turns on data sharing for a Claude model there, Anthropic also gets access to the prompts sent to that model and the responses it returns.